**Q: I've seen that the Brand Voice plugin for Claude Cowork produces brand guidelines. Is there a fixed layout for what it generates, or is it freeform?**

There is a fixed layout. Brand Voice, built by Tribe AI and kept in Anthropic's knowledge-work-plugins GitHub repository, ships a Brand Guidelines Output Template inside its guideline-generation skill. The file is `guideline-template.md`, a raw markdown structure meant to be copied and filled in. Each part is completed from the brand materials and conversations that were discovered and analyzed. One rule shapes the final document: any part with no data is left out entirely, so a finished guideline should not carry empty placeholders. Two companies can therefore end up with documents of different lengths, depending on what material each one had.